Every Monday, a development coordinator at a food bank downloads a spreadsheet of last week's gifts, opens two dashboards beside it, and tries to piece together what happened. He would rather ask a question and read an answer. Fundraise Up for Organizations, a plugin in the Claude marketplace, is aimed at this routine. According to Fundraise Up's listing, it connects an AI assistant to an organization's fundraising data. The listing names three things the connection is for: exploring results, understanding donors, and spotting opportunities. It says users can do these "without exporting spreadsheets or switching between dashboards." Because the assistant is connected to the data, the coordinator's work would move into the chat. The plugin is added through the "Add to Claude" button on its marketplace page.